# Questions and answers: 400 errors on Claude Opus 5.6 and Claude Sonnet 5.6

**Do the two models have the same data-retention rule?**
No. Claude Opus 5.6 returns the 400 "In order to access this model, your organization or workspace must have data retention enabled." unless Anthropic has authorized the organization to use it with zero data retention (ZDR). On a cloud platform, 30-day retention may have to be turned on. Neither Claude Sonnet 5.6 nor Claude Opus 5.5 has this requirement.

**Which `thinking` values fail?**
Both models reject `{type: "disabled"}` and `{type: "enabled", budget_tokens: N}` at every effort level, on Amazon Bedrock too. They share this with Claude Opus 5.5, whose message begins `"thinking.type.disabled" is not supported for this model.` and names `"thinking.type.enabled"` for the budget form. The value `{type: "between_tools"}` is also a 400 on Claude Opus 5.6 and Claude Sonnet 5.6.

**How is thinking reduced, then?**
Omit `thinking` and lower `output_config.effort`:

```json
{
  "model": "claude-opus-5-6",
  "max_tokens": 1024,
  "output_config": {"effort": "low"},
  "messages": [{"role": "user", "content": "Name three sorting algorithms."}]
}
```

**Can a request ask for `speed: "fast"`?**
Only where the Fast Mode page lists it for the platform. Anywhere else, both models respond with 400.

**Why is a schema refused?**
Schemas for structured outputs and strict tools may contain only JSON Schema keywords on these two models. A keyword from outside it, `nullable` for example, produces a 400.

**What happens when the schema is valid but the output never matches it?**
The response is a 200 whose `stop_reason` is `"schema_enforcement_failed"`. Amazon Bedrock differs and returns a 400, so code that serves several platforms should handle both.